A project lead at a regional retailer has spent weeks moving the company's accounting from its old ERP into Arfiti. The work looks complete, and she needs a last check, a recap for management and a sense of what comes before daily use begins.

The Arfiti plugin for Claude, whose listing includes migration from another system, has a command for this final stage:

```
/close-migration
```

It finalizes an ERP migration in three parts. First it runs final verification. It then presents a migration summary, which gives the lead material for her recap. Last, it advises on the next steps for going live with Arfiti. The three parts line up with her three needs: the check, the summary and the guidance on going live.